**Q: So is Claude Managed Agents a hosted chat endpoint, or can Claude actually do things in there?**

Claude can act. Claude Managed Agents (beta) supplies the harness and infrastructure for running Claude as an autonomous agent. Inside a fully managed environment, Claude can securely read files, run commands, browse the web and run code.

The harness is the pre-built layer that takes the place of an agent loop, tool execution and runtime of your own. It also comes with efficiency features built in: prompt caching, compaction and other performance optimizations aimed at high-quality, efficient agent outputs. A request such as "fetch these release pages, run the test script, and summarize the failures" is therefore work that the agent can carry out itself in that environment.